**`s3_mount` and `s3_object` resources with Send Events (Amazon Bedrock)**

An `s3_mount` or `s3_object` resource on a Managed Agents session changes how the beta Send Events endpoint on Amazon Bedrock (`POST /anthropic/v1/sessions/{session_id}/events`) treats the session's sandbox. With either resource present, the request does not wait for the sandbox, and it succeeds even if the sandbox does not start. The session keeps the messages it accepted in that case, so do not send them again.